School administrators use a timetable builder whose "Publish" button unlocks as soon as the agent's session reports that it is idle. Occasionally the button lights up on an unfinished schedule, because the agent had only paused to wait for something from the app.

In Claude Managed Agents, a session status of `idle` alone doesn't mean the turn is over. The deciding value is the `stop_reason` on the latest `session.status_idle` event. When its type is `requires_action`, the client keeps going. Any other type lets the client stop reading. With the TypeScript SDK:

```ts
if (event.type === 'session.status_idle' && event.stop_reason.type !== 'requires_action') break
```

The word "latest" matters most after a reconnect, when the app reads history through `client.beta.sessions.events.list(session.id)`: go by the most recent idle event. A `session.status_terminated` event also ends the loop.